**A session's final reply never reached our export, and nothing errored**

*We poll the Compliance API local session list back to back, each run starting exactly where the last one ran. How did we lose data?*

The exact boundary caused it. A new call in a local session (a Claude Enterprise session on a user's machine) becomes queryable only after a short processing delay. If a session's last call was still indexing during one run, the next run's bound has already passed it, and no later run returns it. The loss is silent and permanent.

Set `updated_at.gte` a few minutes before the previous run's start so that windows overlap. After a run that started at 06:00 UTC:

```bash
curl --fail-with-body -sS -G \
  "https://api.anthropic.com/v1/compliance/apps/sessions/local" \
  -H "x-api-key: $ANTHROPIC_COMPLIANCE_ACCESS_KEY" \
  -H "anthropic-version: 2026-10-21" \
  --data-urlencode "updated_at.gte=2026-10-22T05:55:00Z"
```

Deduplicate the overlapping results on `id`.